`disableBrowserExternalNavigation` is a Claude Code setting that switches off external browsing in the Browser pane of the Claude Code desktop app. The block covers the people using the app as well as Claude. Previews of localhost dev servers in the Code tab are not affected and continue to work. The key belongs only in managed settings, the settings that an organization deploys. The desktop app reads it, while the terminal CLI ignores it. It has no value by default, which means that external browsing is on until an administrator sets it.